The main instruction file for a real estate closing assistant keeps growing. Advice on filling forms and a long write-up of a document library's API now bury the everyday workflow, and the developer wants to move them out without turning judgment calls into rigid code.

An Agent Skill, a directory of instructions and materials that a supported model such as `claude-fable-5-1` uses when relevant, can hold additional Markdown files for specialized guidance and workflows beyond `SKILL.md`:

```
pdf-processing/
  SKILL.md        (main instructions)
  FORMS.md        (form-filling guide)
  REFERENCE.md    (detailed API reference)
```

Instructions are the Skill content type suited to flexible guidance, while code serves reliability and resources serve factual lookup. `SKILL.md` should reference each extra file, since Claude accesses bundled files only when referenced. An unread `FORMS.md` stays on the filesystem and costs zero tokens.